**Which write happens first for an Access Transparency event: feed or log?**

The log comes first. Once an Access Transparency event becomes eligible to appear on your Activity Feed, Anthropic appends it to your organization's transparency log (beta), and only after that does the feed serve it. As a result, an entry can briefly show up in the log before its event reaches your feed, and that gap is not a discrepancy. The log never reveals an event early, because an event enters it only when it is eligible to be served.

What gets appended is called a leaf, one entry of the log's Merkle tree. A leaf is a deterministic serialization of the event's documented fields.